`daily-production-report`, a skill in the Claude for Manufacturing plugin, includes an optional floor view. When the plant has a floor plan on file or attaches one, the skill draws each machine's OEE (overall equipment effectiveness), availability and downtime on a schematic of the floor. The layout is set up once from a PDF or image the user attaches, which is read once and never stored. A person confirms the layout, and it is saved in the `### Floor layout - <site>` section of the plant profile, which is the plant setup page.